Something odd shows up while testing a recipe-planning assistant. It reaches a public nutrition MCP server without trouble, yet the grocery-ordering MCP server returns an error, even though the developer saved a token for the shopper.

Both results follow from one rule in Claude Managed Agents (beta, header `managed-agents-2026-04-01`). A vault holds an end user's credentials, and each MCP credential is keyed by `mcp_server_url`. When no credential in the vaults passed through `vault_ids` matches a server's URL, the platform still attempts the connection, only unauthenticated. A server that needs no login can accept it. A server that requires authentication produces an error.

The developer should confirm that the shopper's vault was passed in `vault_ids` and compare the stored `mcp_server_url` with the URL the agent connects to. That field is locked after creation, so a wrong URL is fixed by archiving the credential and creating a new one.